**The four `BetaManagedAgentsMcpOAuth...Params` classes, sorted into pairs**

`BetaManagedAgentsMcpOAuthCreateParams` and `BetaManagedAgentsMcpOAuthRefreshParams` work together to create an MCP OAuth credential in a Claude Managed Agents vault. `BetaManagedAgentsMcpOAuthUpdateParams` and `BetaManagedAgentsMcpOAuthRefreshUpdateParams` work together to update one. All four are beta classes in the Anthropic Java SDK. In each pair the first class is passed to `.auth(...)` on the request and the second is passed to `.refresh(...)` on the first.

```java
import com.anthropic.models.beta.vaults.credentials.BetaManagedAgentsMcpOAuthCreateParams;        // create: auth
import com.anthropic.models.beta.vaults.credentials.BetaManagedAgentsMcpOAuthRefreshParams;       // create: refresh
import com.anthropic.models.beta.vaults.credentials.BetaManagedAgentsMcpOAuthUpdateParams;        // update: auth
import com.anthropic.models.beta.vaults.credentials.BetaManagedAgentsMcpOAuthRefreshUpdateParams; // update: refresh
```